An account executive uploads a document titled as a confidentiality agreement and expects a quick sign-off, but several pages set out the business terms of the deal itself. The `/triage-nda` skill, in the Legal plugin of Anthropic's knowledge-work-plugins repository, anticipates this case. It tells Claude that if a document is not actually a non-disclosure agreement (NDA), for example because it is labeled as an NDA but contains substantive commercial terms, Claude should flag this immediately as RED and recommend full contract review instead.

RED is the skill's most serious classification, above GREEN (standard approval) and YELLOW (counsel review). Its routing is full legal review, with the instruction "Do not sign." The title on the executive's document therefore does not decide how it is handled; obligations beyond confidentiality do.